**Effort as the first cost tradeoff on the Claude API**

Claude API spend is best measured as cost per completed task. Some ways of reducing it, such as prompt caching and batch processing, lower the bill without lowering output quality. Effort and budgets belong to a different group. They are the first tradeoff levers, and from that point on every lever, including model choice and multi-model architectures, gives up some capability in exchange for lower cost. For that reason they are swept against an eval, one change at a time, so that each change can be kept or reverted on evidence.

Effort is the setting, sent as `output_config.effort`, that scales how deeply a model thinks and how deep its tool calling goes. The model itself stays the same. On models that expose an effort parameter, it is therefore the lever to sweep before switching to another model.

A sweep runs the same sample of requests at several effort levels and records pass rate and cost for each. The resulting curve takes one of three shapes. A flat curve means the lower setting does the workload's work. A steep curve means the higher setting is earning its cost, which is now a measured number instead of a fear. A mixed curve means some tasks flip between passing and failing as the setting changes, and the report should name them.

The result describes one workload on one model. Keep the sample and the outcome check, because a model migration, a major prompt change or a shift in the workload each calls for a new sweep.